**Three Opus versions at one translation agency**

Over time a translation agency's services drifted apart: the quoting service runs Claude Opus 4.5, the glossary builder runs Claude Opus 4.7, and the newest reviewer runs Claude Opus 5.6. The lead developer wants all three to return data in a dependable shape and wonders whether two of them must be upgraded first.

No upgrade is needed for that. Structured outputs in the Claude API, which hold Claude's responses to a JSON schema, are supported on Claude Opus 5.6, Claude Opus 5.5, Claude Opus 5 and Claude Opus 4.8. The earlier Claude Opus 4.7, Claude Opus 4.6 and Claude Opus 4.5 support them as well. Each service can set `output_config.format` for replies or `strict: true` for tool inputs.

The reviewer needs one extra check: Claude Opus 5.6 returns a 400 for keywords outside JSON Schema, such as `nullable`.